To load a shared plugin from the home directory together with a project plugin at `./local-plugin`, a TypeScript program using the Claude Agent SDK has to compute the home path itself, since the SDK does not expand `~`. Node's built-in `node:os` and `node:path` modules handle that job, and the computed string becomes the `path` of a second entry in `plugins`:

```typescript
import { query } from "@anthropic-ai/claude-agent-sdk";
import * as os from "node:os";
import * as path from "node:path";

for await (const message of query({
  prompt: "Hello",
  options: {
    plugins: [
      { type: "local", path: "./local-plugin" },
      {
        type: "local",
        path: path.join(os.homedir(), ".claude", "custom-plugins", "shared-plugin")
      }
    ]
  }
})) {
  // Both plugins are available here
}
```